**How to find the documentation for Anthropic's Claude API**

Anthropic publishes the documentation for its API, the interface through which a program works with Claude, on a site called Claude Docs. The API overview page is at this address:

```
https://docs.claude.com/en/api/overview
```

To open it:

1. Open a web browser.
2. Enter `https://docs.claude.com/en/api/overview` in the address bar.
3. Bookmark the page under a name such as "Claude API documentation" if you expect to return to it while building.

The address is easier to remember in two parts. The host is `docs.claude.com`, which is the Claude Docs site. The path is `/en/api/overview`, which leads to the overview page for the API.

The Claude Help Center at support.claude.com is a separate site. When it answers the question of where Anthropic's API documentation can be found, it refers readers to Claude Docs and gives the same overview link. A developer who wants the API documentation can therefore go straight to `docs.claude.com`.